**Q: Our plan is to open the AI rollout by showing everyone their knowledge gaps so they feel some urgency. That should get people moving, right?**

It is more likely to slow them down. Claude Academy's tutorial "Building AI-fluent organizations" says people get cautious when an AI rollout focuses on what they don't know yet. They experiment and explore when the rollout builds on what they already do well and applies those strengths to new tools. When Anthropic asked people what they hoped for with AI, professional excellence topped the list. Start from the work your staff are already good at, and introduce the AI tools as a new place to apply those strengths.